# Troubleshooting: a Claude Code plugin has an unexpected name or version

These cases apply to a Claude Code plugin that has both a manifest (`.claude-plugin/plugin.json`) and a marketplace entry, the marketplace's record for that plugin. In the examples, the manifest declares `"name": "deploy-tools"` and `"version": "1.2.0"`, while the entry declares `"name": "team-deploy"` and `"version": "2.0.0"`.

**`enabledPlugins` doesn't use the name from `plugin.json`.**
This is expected when the two names differ. The `enabledPlugins` setting refers to the plugin by the name in the marketplace entry, so look for `team-deploy` there and not `deploy-tools`.

**The plugin's components don't carry the marketplace name.**
Components, meaning the skills, commands, agents and similar parts that the plugin provides, are namespaced under the manifest name. In this example they belong to the `deploy-tools` namespace even though the marketplace lists the plugin as `team-deploy`. Renaming the entry doesn't move them. To change the namespace, edit `name` in `plugin.json`. To avoid dealing with two names, give the entry and the manifest the same one.

**A version bump in the marketplace entry had no effect.**
The manifest's `version` overrides the entry's, so Claude Code treats this plugin as `1.2.0` and not `2.0.0`. Update `version` in `plugin.json`. The direction is easy to get wrong, since the entry does override the manifest for `defaultEnabled` and for display fields such as `displayName`.

**Toggling `strict` changed none of this.**
The entry's `strict` field decides whether the entry may add components to a plugin that has its own `plugin.json`. The rules for `name` and `version` hold whether `strict` is `true` or `false`.